`DIR/judge/screen_r{r-1}.md` is where the judge of the math-proof siege skill, planning round r in run directory `DIR`, writes its screening verdicts on the previous round's queries. It has one line per query, in exactly one of these forms:

```
round{r-1}_q{k}: OK
round{r-1}_q{k}: DEGENERATE: one-line reason
```

A query whose status is no answer gets "DEGENERATE: no answer". A partial query's `.partial.md` file faces the same test as a finished file, and being unfinished is not itself degenerate.